**Q: Syntax for invoking an MCP tool from Rust with rmcp?**

Build a `CallToolRequestParams` from the tool's name, attach arguments if there are any, and pass the params to the session's `call_tool` method. rmcp is the Rust library that the 2026-07-28 Model Context Protocol (MCP) client tutorial uses, and the call looks like this:

```rust
let mut params = CallToolRequestParams::new(name.to_string());
if let Some(arguments) = input.as_object().cloned() {
    params = params.with_arguments(arguments);
}
let outcome = session.call_tool(params).await;
```

In this snippet, `name` is the tool name and `input` is a `serde_json::Value`, both taken from a `tool_use` block in Claude's response. The `.with_arguments(arguments)` step applies only when the input is a JSON object; otherwise the params go out with the name alone. `call_tool` yields a `Result`, so handle both the `Ok` and `Err` cases.